The rollout checklist at a restaurant-inventory software company has three lines: have an admin agree to Anthropic's terms, create two workspaces, then route qualifying restaurant chains to the one that keeps no data. The checklist assumes that the first line changes how the workspaces retain data.

That assumption fails if the company lacks Legacy ZDR (ZDR means zero data retention). Without Legacy ZDR, an organization's workspaces on Claude Platform have standard data retention, and accepting the Platform Zero Data Retention terms does not alter that by itself.

The checklist needs an earlier step. Check a new workspace's setting on the Data retention page of the Claude Console to see whether the organization has Legacy ZDR. If it doesn't, ask the Anthropic account team about getting it, and do so before separating eligible end customers' traffic from other traffic.